A lone frontier agent can beat an orchestrator team on price simply by checking less. While building the Claude Cookbook orchestrator-pattern notebook for Managed Agents, the authors saw an unconstrained solo agent settle for a single source per fact, read much less and cost less than the frontier-planner-plus-cheap-workers team. Its output was less rigorous, so the two bills measured different products. A fair comparison keeps the verification standard identical in both arms, which is called holding the comparison to matched rigor.